An operations lead at a logistics company has a Claude-based service that works well on a developer's machine. The current launch plan is one line long: switch it on for everyone on Monday. She wants a checklist before she agrees.

An evaluation answer in the Claude Cookbook guide "Retrieval augmented generation" (July 2, 2024) lists seven things that a reliable deployment should include:

1. Retry logic for error handling
2. Thorough staging and testing
3. Load testing
4. Error handling and logging
5. A gradual rollout
6. Documentation and training
7. Monitoring and alerting

She can assign an owner to each item and review all seven before launch. Her Monday plan conflicts most directly with the fifth item, since a gradual rollout replaces releasing the service to everyone at once.